Before a release pipeline can upload plugin versions with `POST /v1/organizations/plugins/{plugin_id}/versions`, it needs a credential whose scope the endpoint accepts, such as `write:plugins`. A job that only lists or downloads through `GET` endpoints can use `read:plugins`. In a Claude Enterprise organization, creating this credential falls to the primary owner. What the primary owner issues for the Plugins API is a scoped Enterprise Admin API key.